Settlement timing is something Anthropic's Small Business plugin asks the owner for, and never guesses, when the store connector cannot see payouts. Its connector map attributes that gap to connector scopes that leave out Shopify Payments. The same connector does expose stock levels (read one `productId` at a time), orders, customers, products with their images and ShopifyQL analytics. These capabilities and limits belong to the Shopify connector.